A stretch with no per-request Inference hooks activities in the Claude Compliance API feed, `GET /v1/compliance/activities`, does not show that inspection was working. Those activities stop being recorded while inspection is suspended. Requests in that period either pass uninspected (fail open) or get rejected (fail closed), depending on the organization's failure handling setting. This state is the tripped Inference hooks circuit breaker, logged as `inference_hooks_circuit_breaker_tripped`.